Two tickets should go out on the first day, before anyone at the ceramics manufacturer touches the form. Its contract-drafting vendor, whose tool runs on Claude, asked the company to apply to Anthropic, and the developer in charge knows none of the corporate facts.

An application from a vendor's link, for zero data retention or Enterprise Frontier Safeguards (EFS, in beta), draws most of its answers from other teams, so they should be asked early.

The ticket to Legal requests the legal name and addresses, the registration country, number and date, and the majority owner with any record of ownership.

The ticket to Finance requests at least one publicly available figure together with its source. Revenue, valuation, funding raised, or number of employees all qualify. Universities and public bodies give different details and can skip some of these items.